The SDK classes that connect Claude's browser use or computer use to your own browser or desktop aren't documented for Claude Fable 5.2 or Claude Mythos 5.2 on Amazon Bedrock. Anthropic's docs list neither model on Bedrock for these classes. A project that reaches either model through Bedrock, where `bedrock-runtime` is the only endpoint serving them, shouldn't count on the classes being usable.